**The page reads fine, but the file on the laptop doesn't**

An accountant asks Claude, in the panel next to his browser, to summarize a bank's fee page, and it works immediately. Next he asks it to compare those fees with a spreadsheet saved on his laptop. The Claude Desktop app is closed, and Claude can't get to the file.

The two requests have different requirements in Claude in Chrome, the browser extension for paid Claude plans. The side panel reads the current tab with no extra setup. Three kinds of task need the Claude Desktop app open and connected: those that use local files, those that use the computer itself, and those where Claude drives Chrome from another surface. This holds even though the side panel's Claude Cowork session runs in the cloud.

To finish the comparison, he opens Claude Desktop, makes sure it is connected, and asks again.